# Troubleshooting Claude Code deep links

Deep links are `claude-cli://` URLs that open Claude Code in a new terminal window. The entries below cover links such as `claude-cli://open?repo=acme/payments`, where `repo` is a GitHub `owner/name` slug.

**The link is not clickable on the page.** The platform that displays a runbook, alert, dashboard or CI notification must allow custom URL schemes. GitHub-rendered Markdown does not allow `claude-cli://`, so a README, issue or wiki there shows only the link's label. To test the URL apart from the page, paste it into the browser's address bar or open it from the shell.

**The link does not open on this machine.** Claude Code has to register its `claude-cli://` handler first. Start an interactive Claude Code session on that machine, send a prompt, and try the link again.

**The session started in the home directory.** Claude Code resolves `repo` only to a local clone that it has seen before, and it uses the home directory when nothing matches. Run `claude` once inside your clone. Each run in a Git repository records that directory's path against the repository's slug.

**The wrong copy of the repository opened.** Clones and worktrees are recorded separately, and the link selects the one where `claude` ran most recently. Read the path in the welcome header. If you want a different copy, run `claude` there so that it becomes the latest.

**The branch is not the one you expected.** A deep link never switches the checked-out branch. The session begins in whatever state the directory is currently in.